A nurse hoping to visit her sister in April has heard that Claude can now answer questions from her bank accounts, and she doesn't know where to begin.

Anthropic's suggested start for Personal Finance in Claude, announced November 5, 2026 as a beta rolling out on the Pro, Max, and Ultra plans in the US, is small:

1. Open Personal Finance when it appears in Claude's sidebar.
2. Connect one account.
3. Ask a single question.

Hers could be one of Anthropic's examples, "Can I afford a trip this spring?" or "How much could I save each month?" The Help Center holds the setup steps and explains how her data is used and kept, and the Privacy Center has more details on privacy.